**Missing email or group claims from Okta**

An id_token without `email` or `groups` is possible when a Claude apps gateway signs Claude Code developers in through Okta and `oidc.issuer` names the org authorization server, for example `https://example.okta.com`. The gateway can take the claims from the userinfo endpoint instead, and the setting for that is `oidc.userinfo_fallback: true`. If you need group claims, the groups claim filter of the Okta app must also allow your groups, and the gateway must request them through `oidc.scopes: [openid, profile, email, offline_access, groups]`.